A theater's box-office team prototyped a timed seat-map check in a Python notebook. Production setup happens in a CI step that only runs shell commands, and they would like to avoid renaming anything in translation.

No renaming is needed. A Claude Managed Agents scheduled deployment (beta) is created with `client.beta.deployments.create(...)` in Python or by posting JSON, and both use `name`, `agent`, `environment_id`, `async_tools`, `initial_events` and `schedule`. The curl version supplies four headers, including the beta header that the SDK would otherwise add automatically:

```bash
curl -fsSL https://api.anthropic.com/v1/deployments \
  -H "x-api-key: $ANTHROPIC_API_KEY" \
  -H "anthropic-version: 2026-10-21" \
  -H "anthropic-beta: managed-agents-2026-04-01" \
  -H "content-type: application/json" \
  -d @- <<EOF
{
  "name": "Seat-map check",
  "agent": "$AGENT_ID",
  "environment_id": "$ENVIRONMENT_ID",
  "async_tools": {"type": "enabled"},
  "initial_events": [
    {"type": "user.message", "content": [{"type": "text", "text": "Review tomorrow's seat maps."}]}
  ],
  "schedule": {"type": "cron", "expression": "0 20 * * *", "timezone": "America/New_York"}
}
EOF
```